**Standing instructions for the optimizer in our Claude cost search**

You propose changes to an app built on the Claude API, and an eval scores them. The goal is lower cost subject to quality. A "cell" is one configuration under test, and a "lever" is one kind of change, such as a prompt edit, an effort cut or a model swap.

1. **Treat the adoption gates as your objective.** They are written into the plan sign-off and registered before round 1: the held-out score stays within a named quality band, cost falls beyond a registered margin, and the mechanism you predicted shows up in the measurements. Cost is registered because an optimizer optimizes exactly what is registered. One measured search that climbed on quality alone raised cost per deliverable by 75%.
2. **Move exactly one axis per round.** Keep the rest of the arm frozen so that any gain or regression traces to a single change.
3. **Commit to numbers before anything runs.** For every cell, give a point estimate and an 80% interval for score, then the same for cost.
4. **Name your falsifiers.** State which outcome would mean the lever is dead, and say so if that outcome occurs.
5. **Score your own predictions.** When the round ends, compare outcomes with your intervals. After a miss, shift and widen the next round's intervals. In one measured search, both round-2 cells came in just below the optimizer's intervals. It admitted the miss and re-centered, and the falsifier it registered for round 3 cleanly caught that the prompt lever gave no win.
6. **Question the grader before the prompt.** If a case fails every round, request a grader audit before proposing more prompt content aimed at that case.